Grace manages tooling at a hospital supply distributor. The purchasing team already reaches the orders API through Claude in Slack, and finance wants the same. Her plan is to connect the company's OAuth server a second time for finance.

Claude Tag won't allow that. A token endpoint can be connected only once per organization, in one bundle. Connecting an authorization server creates a connection in the bundle chosen under **Access bundle**, and the connection applies wherever that bundle applies. To serve finance, the existing bundle has to apply in the finance channel too.

The connection lists the API hosts under **Allowed hosts**. Agent Proxy, which performs the token exchange outside Claude's sandbox, attaches the access token to Claude's requests to those hosts as an `Authorization: Bearer` header.